**Getting a disorganized document folder ready for auditors**

Before a SOC 2 audit or a similar compliance review, a team may hold its policies, contracts, and records in one scattered folder under unhelpful names. The goal is a collection that is organized, clearly named, and fit for regulatory review. The Anthropic product suited to this job is Claude Cowork, which is used in the Claude desktop app and does the organizing and naming on the folder the team provides.